**Q: Removed a tool mid-run, but Claude had already called it in that message. Does the call still go through?**

It doesn't. In the Anthropic Python SDK tool runner with the `inline-tools-2026-09-15` beta, `runner.remove_tools()` takes effect at once: the runner stops running that tool, and a call already present in the message you're handling is answered with the same "not found" error result that an unknown tool would get. You can pass either the tool objects or their names.

To restore a removed tool, hand it to `runner.add_tools()` again. Server tools, which the API runs rather than the runner, behave differently: removing one only informs the model.